A four-line JSON file that Claude opens in the Claude API's code execution sandbox is reported like this:

```json
{
  "type": "text_editor_code_execution_view_result",
  "file_type": "text",
  "content": "{\n  \"setting\": \"value\",\n  \"debug\": true\n}",
  "num_lines": 4,
  "start_line": 1,
  "total_lines": 4
}
```

The file's text sits in `content`, its kind in `file_type`, and three numeric fields describe the lines. The call behind this result is a `text_editor_code_execution` operation whose input sets `command` to `"view"` and `path` to `"config.json"`.